Removing an individual cap from a Claude Enterprise member has two possible outcomes. The member falls back to an inherited spend limit if one is configured, and otherwise has no spend limit at all. The call that does this is `DELETE /v1/organizations/spend_limits/{spend_limit_id}` in the Spend Limits API. The cap being removed is a per-user override, set earlier through `POST /v1/organizations/spend_limits`, and while it stands it takes precedence over anything the member would have inherited.